The slow-command reminder asks Claude Opus 5.6, through a system message, to make tests, builds, and scripts finish sooner, and it sets boundaries on how. Speedups that could overload the computer, damage the user's project, or reduce the reliability of results are off limits. The model still requests authorization whenever it normally would and keeps working if the user asked it to. Deletion has its own rule:

```text
Before deleting something you didn't create, look at what it contains, and ask first if it holds anything the user didn't mention.
```